A 404 from the API while working with External Storage in Terraform can mean that Anthropic has not enabled External Storage for the organization. External Storage is a bucket in the organization's own cloud account that receives inference data from Anthropic. The Anthropic Terraform provider exposes it as `anthropic_beta_external_storage`, and using it also calls for a credential at the organization level.